**Claude Code: capturing `session_id` and passing it to `--resume`**

`--resume` pairs with `--output-format json` in a two-line shell pattern for Claude Code's non-interactive mode, `claude -p`:

```bash
session_id=$(claude -p "Start a review" --output-format json | jq -r '.session_id')
claude -p "Continue that review" --resume "$session_id"
```

The first line starts a conversation, pipes the JSON output to `jq`, and stores the `session_id` value in a shell variable. The second line sends a new prompt into that same conversation.